**Q: Healthcare providers are listed as users of the Owkin connector for Claude, so I assume it's a general clinical tool and my biomarker team isn't really the audience?**

That reading misses a condition. The Owkin integration with Claude, which gives access to Owkin's Pathology Explorer agent for H&E slides, is intended for pharma researchers and healthcare providers on a Research Use Only basis. A biomarker team is squarely in the intended audience. The example user groups are:

- translational and immuno-oncology researchers
- novel drug discovery teams
- drug development and biomarker discovery teams
- digital pathology research groups
- companion diagnostic development groups

The Research Use Only label applies to healthcare providers who use the connector.